Last week a developer at an online thrift marketplace added `anthropic[aiohttp]` to the project's requirements, hoping to help an async job that titles many listings at once. The job still creates its Claude API client with a bare `AsyncAnthropic()`, and she suspects a step is missing.

She is right. The Anthropic Python SDK's async client defaults to the httpx2 backend, and the switch to aiohttp is made in code. The class for it is `DefaultAioHttpClient`, imported from `anthropic` itself, and an instance goes into the `http_client` argument:

```python
from anthropic import AsyncAnthropic, DefaultAioHttpClient

async def title_listings():
    async with AsyncAnthropic(http_client=DefaultAioHttpClient()) as client:
        ...
```

The listing requests go inside the `async with` block. This backend is intended for high-concurrency async workloads like hers, and it depends on the `anthropic[aiohttp]` extra staying installed.